Ngozi is retiring an old remote MCP server for ticket lookups, but several developers added its URL to their own settings months ago. She doesn't need to chase each of them. In the Enterprise Admin Console, under **Organization settings > Desktop 3P**, the **Connectors** page has a field called **Blocked plugin MCP servers**. Despite the word "plugin" in its name, Claude Code in the terminal doesn't connect to any remote MCP server whose URL matches an entry, including servers that developers add themselves. Ngozi adds an entry that matches the old server's URL. If a colleague reports that lookups still work right after the change, that is expected: a server that the developer added and that was already running when she blocked it keeps answering in that session.